**The `"enabled"` thinking type is rejected under preserved thinking**

`"enabled"` is not an accepted thinking type on Claude models with preserved thinking (Fable 5.2 and 5.1, Mythos 5.2 and 5.1, Opus 5.6 and 5.5, Sonnet 5.6 and 5.5, Haiku 5.5). They respond to it with a 400 error. When a conversation arrives from a model whose requests used it, change the value:

```text
thinking: {"type": "enabled"}    400 error
thinking: {"type": "adaptive"}   send this instead
```

Omitting `thinking` altogether also results in adaptive thinking on these models.